Retrying a refused stream on a second model is normally possible either inside the Claude API (server-side fallback) or in the SDK (client-side fallback). One model restricts both routes. The in-API retry can't be used with it at all, and the SDK retry applies to just some refusals during streaming. That model is Claude Haiku 5.5.